With a deadline close, Oliver, a startup's operations lead, notices that two items on his supplier checklist have nothing to do with each other. Adding a row to the tracking spreadsheet doesn't have to wait for the contract, and the contract doesn't have to wait for the spreadsheet.

In Cowork, a workspace in Claude, he can ask Claude to spin up subagents, which handle independent tasks at the same time. Updating the vendor tracker and generating a contract are a good pair because neither depends on the other's result. Oliver might write:

```
Spin up subagents to update the vendor tracker and generate the MSA in parallel.
```

The MSA here is the master service agreement built from his template. The condition is independence: subagents suit tasks that don't rely on each other.